**Q: I assumed the Claude Cookbook's chunked summarizer takes a list of files. How do I pass it three related subleases?**

It takes one string, so you join the documents first. The Claude Cookbook guide "Summarization with Claude" (August 7, 2024) concatenates its three related sublease documents in Python and hands the result to its chunking function:

```python
text = document1 + document2 + document3
long_summary = summarize_long_document(text)
print(long_summary)
```

`summarize_long_document` is the guide's meta-summarization function. It cuts the combined text into chunks, summarizes each chunk with `claude-haiku-5-5`, and merges those interim summaries into one overall summary with `claude-sonnet-5-5`. A single very long document goes through the same function, with no concatenation step needed.